An operations manager at a fulfillment company has been using Claude to check warehouse data, and now he wants more. A recount showed the wrong quantity on a shelf, a client's order needs editing, and a fee has to be billed. Can he make those changes from Claude too?

He can if he grants write access, which is optional in ShipHero MCP, the Claude marketplace plugin that connects Claude to a ShipHero account. With write access he can create and update orders, manage holds and tags, adjust inventory, move stock and build kits. He can also create purchase orders, process returns, record shipments and add 3PL (third-party logistics) charges. The recount calls for an inventory adjustment, the edit for an order update, and the fee for a 3PL charge. He enables this by choosing read-write access, not read-only, when he authorizes the plugin.